**Creating the CMEK key from the AWS CLI**

*CLI command for the KMS key for CMEK on Claude Platform on AWS? And what do I hand over afterwards?*

Save the key policy you wrote for customer-managed encryption keys (CMEK) as `key-policy.json`, then run this AWS CLI command, with the key's region in place of `<REGION>`:

```bash
aws kms create-key \
  --region <REGION> \
  --description "Anthropic CMEK" \
  --key-usage ENCRYPT_DECRYPT \
  --policy file://key-policy.json
```

The value to keep from the output is `KeyMetadata.Arn`, the ARN of the new key. The person who adds the key in Claude needs that ARN. Create the key in the AWS account hosting your Claude Platform on AWS organization, and use the same region as the workspace that will receive the key.